**How does ppt-template-creator actually inspect a template, and what is it most concerned with getting right?**

Precise placeholder positions are the priority. Anthropic's ppt-template-creator skill (in the anthropics/financial-services repository) marks their extraction as critical because those positions determine the content area boundaries. Its analysis code opens the file with python-pptx's `Presentation`, walks every layout, and reads each placeholder's index, type, position and size. An excerpt:

```python
from pptx import Presentation

prs = Presentation(template_path)

for idx, layout in enumerate(prs.slide_layouts):
    print(f"\n[{idx}] {layout.name}:")
    for ph in layout.placeholders:
        try:
            ph_idx = ph.placeholder_format.idx
            ph_type = ph.placeholder_format.type
            left = ph.left / 914400
            top = ph.top / 914400
            width = ph.width / 914400
            height = ph.height / 914400
        except:
            pass
```

The outer loop covers `prs.slide_layouts` and the inner one covers `layout.placeholders`, so every placeholder on every layout is visited.